Monthly API credits for a Claude Team plan are shown in the Claude Console. They appear under Settings > Billing in the Console organization linked to the plan, and each credit is listed with its amount and its expiry date. This API usage is never charged to the Claude plan.